**If a Claude scheduled task posts a wrong digest to our team channel, isn't that on the AI rather than on any of us?**

No. Automating the work with Claude changes how it gets produced, but accountability remains with people in your organization. A scheduled task (a saved prompt Claude runs on a schedule) that posts a digest to a shared channel needs a human owner. So does a skill (instructions for a specific task) that a champion, one of your internal adoption leads, publishes. That owner should be able to explain the output, defend it and fix it when it is wrong. If you direct the rollout, your ownership does not pass to Claude because a step now runs automatically.